Two developers on the same project can hit trouble on the same day and need different help desks. One has a question about a bill and contacts Google Cloud Support, which is also responsible for the Google Cloud account and for access. The other keeps getting an error from the API and contacts Anthropic Support, whose remit is Claude itself, with models and rate limits included alongside API errors. This two-provider arrangement is how support works for Claude Models on Google Cloud (Anthropic managed), the offering in which Anthropic runs the Claude API.